A catering firm's developer has sketched a homemade gatekeeper that would sit in front of everything her agent does: shell commands, a connected calendar service and her own "reorder supplies" function. Claude Managed Agents already offers this control through permission policies, written as `"permission_policy": {"type": "..."}`. With `always_allow`, calls run automatically. With `always_ask`, they wait for approval. With `auto`, the server evaluates each one. Policies cover all three kinds of tool: the prebuilt agent toolset, MCP toolsets (capabilities from connected MCP servers) and custom tools. The reorder function needs extra care, because a custom tool is executed by her application, which must act on the outcome itself. Her code receives an `agent.custom_tool_use` event, reads its `evaluated_permission`, and only if the call is allowed runs the function and sends back a `user.custom_tool_result` event.